Most of the marketing team at Hana's agency stays comfortably inside the monthly Claude allowance that their group shares as a standard amount per person. One strategist, who hands Claude long research jobs, keeps getting paused in the third week. Hana, an Owner of the agency's Claude Enterprise organization, has thought about raising the amount for the whole team just to unblock him.

She doesn't need to. Claude Enterprise offers an individual spend limit, a monthly limit set for a single member. It takes precedence over any group spend limit, which is the per-member monthly amount a group assigns to everyone in it. Hana can give the strategist his own higher figure and leave the group's limit unchanged for his colleagues. Individual spend limits can also be handled through the Spend Limits API. The organization spend limit still applies on top.